A team comparing ways to access the Claude API may want to know where fast mode is unavailable and where billing and limit management follow different rules, even though the standard Claude API rate limits still apply. Claude Platform on AWS fits that description. Request planning there can use the standard rate limits, but a design that depends on fast mode will not work on that platform.